Some Claude projects reach the prompting stage too early, before the use case has a clear definition of success or an empirical way to test for it. Anthropic advises spending time on that preparation, along with having a first draft prompt, ahead of any prompt engineering. Tips and guidance for this earlier stage appear in the documentation under the title "Define success criteria and build evaluations."